Paulo manages software for a chain of bakeries and wants one container of remembered notes per shop. He needs to make those containers, list them, change one, set one aside and remove one entirely.

Such a container is a memory store in the beta Bedrock API, which the Claude Platform docs describe with six endpoints:

```
POST   /anthropic/v1/memory_stores                             create
GET    /anthropic/v1/memory_stores                             list
GET    /anthropic/v1/memory_stores/{memory_store_id}           retrieve
POST   /anthropic/v1/memory_stores/{memory_store_id}           update
DELETE /anthropic/v1/memory_stores/{memory_store_id}           delete
POST   /anthropic/v1/memory_stores/{memory_store_id}/archive   archive
```

The path segment is `memory_stores`, with an underscore. For a new shop, Paulo sends `POST` to the collection path. On one store's path, `GET` retrieves it, `POST` updates it and `DELETE` deletes it. Archiving is a separate `POST` that ends in `/archive`.